Checking spend against a budget from inside Claude involves finding the budget and reviewing its summary, details, and categories, sometimes with a lookup of the related client, matter, or scoping code. In the Litera connector for Claude, all of these tasks fall under Foundation Scoping. Access to it depends on the firm having the matching Litera Foundation product.